**How solid is the evidence for `xhigh` effort on Claude Opus 5.5? I'm tempted to max it out for our refactoring bot.**

The measured gain is small and rests on less data than the other settings. Effort is the request setting that trades cost for intelligence. On Anthropic's SWE-bench Pro coding subset, Claude Opus 5.5 at `xhigh` scored about 1.4 points above `high` and cost 2.5 times as much as `high`.

That `xhigh` number comes from a single run. The figures for `low`, `medium` (the model's default) and `high` each average two runs. All of them were made on September 19 to 20, 2026, under a 16,384-token cap per turn, which cut off 2 `xhigh` attempts. Try `xhigh` on your own refactoring tasks before accepting the higher cost.